A private browsing window is one option for members who are asked to reconnect Claude's Microsoft 365 connector because of a Microsoft Entra sign-in frequency policy. The other option is signing out of Microsoft in the browser before reconnecting. This advice applies when an admin keeps the Conditional Access policy as it is, so that periodic reconnects continue, instead of excluding Anthropic's IP ranges from it.